# An ELA lesson from placement to follow-up under `k12-lesson-differentiation`

The `k12-lesson-differentiation` skill (repository anthropics/k12-teacher-skills) writes a teacher plan for a tiered English language arts lesson. Four of its sections map onto moments in the lesson.

**Before the lesson: Flexible Grouping.** The plan lists current tier assignments and the basis for them. That basis may be a prior writing sample, an ORF (oral reading fluency) score or an exit ticket, or the note "Default profile applied — no diagnostic data available".

**During work time: the mid-lesson checkpoint.** This is the first of two required elements of the Formative Check. It happens while students read or write, and it must name a trigger or artifact, such as collecting two student samples after the annotation task. "Circulate and observe" does not pass.

**When a student finishes early: Anchor Activity.** The plan pulls `from_shared: anchor_activity`, the same student-facing task printed on every student material. One teacher-only line is added, saying when to deploy it and why it requires genuine ELA thinking.

**At the close: the exit ticket.** The second required element sorts students into Got it, Almost there or Needs re-teaching, and states what a student must produce to land in each bucket for this particular lesson. Bucket labels with no lesson-specific criteria fail.

**After the lesson: Next Steps.** Students in "Got it" connect to the forward standard or the upcoming lesson. Those in "Almost there" get a targeted small-group or conferring move aimed at their specific gap. "Needs re-teaching" leads to a specific reteach strategy, or to a Tier 2/3 flag if the gap is persistent.

**Regrouping.** The Flexible Grouping section must say explicitly that groups can be revised after the formative check.